**Q: Does exit 2 block on every single Claude Code hook event? I'd like my SessionStart hook to halt things when the environment looks wrong.**

Not on every event. Exit code 2 is the blocking code almost everywhere, but a few events ignore blocking entirely, such as Notification and SessionStart. Both carry on regardless of what your hook returns. They differ in how they treat standard error: SessionStart shows it to you only, and Notification ignores it. So your SessionStart hook can warn you about the environment through standard error, but it can't halt the session. To actually prevent an action, put the check in a PreToolUse hook, which fires before a tool call and can block it.